**Q: I changed `-workspace-claim-size` to `0` and restarted `cma-dispatcher`. Will it now treat my older Sandboxes as having no volume and delete the ones that never recorded a handoff?**

A: No. On the direct path (`-claim-mode direct`), `cma-dispatcher` (anthropics/anthropic-cli) decides whether a Sandbox has a workspace claim by reading the stored Sandbox, precisely because `-workspace-claim-size` may have been set to `0` after that Sandbox was created. The flag's current value doesn't settle it.

A Sandbox stored with a workspace claim, the volume claim behind the session's `/workspace`, is kept after a restart even when no handoff was recorded on it. The record is written only after a pod collects its work item, so the volume may already hold files from a turn whose record never landed.